**Q: Picking a base image for a Claude Agent SDK container. Minimum language versions?**

The container needs the language runtime of whichever SDK you use:

| SDK | Required runtime |
| - | - |
| Python Agent SDK | Python 3.10+ |
| TypeScript Agent SDK | Node.js 18.14+ |

A Python service therefore needs an image with Python 3.10 or later, and a TypeScript service needs Node.js 18.14 or later. Check the minor version on the Node.js side, because the floor is 18.14, and 18.0 through 18.13 fall below it. On the Python side, 3.9 and older don't meet the requirement.